**Troubleshooting a `ShoppingAgent` host: questions and answers**

These answers concern `shopping_agent_runtime`, the Messages API turn loop for the shopping agent in anthropics/commerce-agents. The host is the application that calls `stream_turn` and renders its events.

*Why did a turn finish with an `error` event and a plain notice?*
The runtime ends a turn that way when the model declines it, when it runs past the context window, or when it showed nothing.

*Why did an exception reach my code?*
API and stream errors propagate out of `stream_turn`. Catching them and emitting an `error` event is the host's job, and `examples/demo_common/host.py` shows it being done.

*Why does one component arrive more than once?*
`ui_partial` events carry the component while its call is still streaming, and the `ui` event carries the validated, enriched payload. A `cart_update` event holds the entire cart after a write. All event types are listed in `commerce_common/streaming.py`.

*What does a nonzero `results_cleared` on `turn_complete` mean?*
The loop used for a model before 5.5 compacts a long `messages` list, and the host then stores the whole list again. That loop also sends the context as a second system block, forces grounding reads, and ends the turn on its chips (`round_closes_turn` in `commerce_common/turn.py`). See "Earlier models" in `docs/deployment.md`.

*Where does the client get credentials, and do tests need them?*
By default the client takes `ANTHROPIC_API_KEY`, or a token and base URL, from the environment. `pytest shopping-agent/runtime-messages-api/tests` needs none, because `commerce_common.testing.FakeClient` scripts the model.